Do you want to hear about risk findings by email? On a server running self-hosted Claude Managed Agents, that takes one task ahead of time: set up email on the server. This comes first, before the alerts can reach you. The alerts are part of risk detection, the feature that reviews the agents you select in the console on your server.